**Saw `"allowed_callers": ["direct"]` on a web search tool in an example config. What does that switch off, and why would anyone set it?**

On `web_search_20260209` and later, it switches off dynamic filtering, the step where Claude runs code to filter search results. Claude then calls web search directly. A Python Messages API tool entry with the setting looks like this:

```python
tools=[{"type": "web_search_20260209", "name": "web_search", "allowed_callers": ["direct"]}]
```

One reason to set it is data retention. Claude's web search tool is eligible for Zero Data Retention (ZDR), with restrictions applying to Covered Models. Dynamic filtering, however, is what makes these versions ineligible for Legacy ZDR, EFS ZDR and HIPAA readiness by default. The other reason is compatibility: models that don't support programmatic tool calling require the setting.